Imani, a policy analyst, finishes her import and finds that Claude no longer knows her preferred briefing format, and the skill she built for citations isn't there.

When moving from Claude Enterprise to Claude Desktop on 3P (Claude Desktop on a third-party provider), plan to move three things by hand:

- **Memory:** An export contains it, but the import brings over chats and projects. Imani can ask Claude in claude.ai to write out her memories, then paste what she wants into Global instructions (Settings > Cowork) or a project's instructions.
- **Personal instructions:** She copies the text from Instructions for Claude in claude.ai settings, called Instructions in the newer Settings layout.
- **Skills she built:** She downloads them from Customize > Skills.

If the whole team wants the citation skill, an admin can share it with everyone through a plugin marketplace.